Why does `cd build && docker compose up` remain in Claude Code's Bash sandbox when `docker *` is excluded? The call changes directories. A `cd`, `pushd`, or `popd` at any position in a Bash call is a shape that Claude Code can keep sandboxed, and excluding `cd` as well won't release this example. The exclusion in question lives in the `sandbox.excludedCommands` setting, whose entries otherwise name commands to run unsandboxed:

```json
{ "sandbox": { "excludedCommands": ["docker *"] } }
```